Channels in Claude Duet (research preview) are separate spaces for different topics, and they share the same memory. They're optional: you don't need any to get started with the agent. Add a channel when a topic keeps coming up and you want to keep it apart from your main thread. Some people keep one per client, and others keep one per area of the business, such as sales, staffing, and events.